Browser actions can cause modes other than Auto and Claude tab Manual to send session details to the provider in Claude Desktop on third-party (3P) with an LLM gateway. Two conditions apply: Anthropic has ended the built-in check of risky actions, and Auto mode is allowed. The details, for example rules, folder paths and a user name, are sent as `safeguards`, accompanied by an `anthropic-beta` value.